Marta is writing a C++ program on a Linux server that joins video sessions and processes the uncompressed frames itself. While filling in the initialization parameters, she finds a memory setting for that data and wonders which value to pick.

The video-sdk/linux skill in the partner-built Zoom plugin (in the GitHub repository anthropics/knowledge-work-plugins) says to always use heap memory mode for raw data in the Zoom Video SDK for Linux. Raw data means the YUV420 video and PCM audio that the SDK hands to the application. The setting concerns Marta because the Linux SDK has no Canvas API for SDK-rendered video, so the Raw Data Pipe is the only option. Video, screen share and audio each have their own field:

```cpp
init_params.videoRawDataMemoryMode = ZoomVideoSDKRawDataMemoryModeHeap;
init_params.shareRawDataMemoryMode = ZoomVideoSDKRawDataMemoryModeHeap;
init_params.audioRawDataMemoryMode = ZoomVideoSDKRawDataMemoryModeHeap;
```